**Why does the EFS verify role get to read bucket tags and describe the KMS key? Is Anthropic actually using those?**

Anthropic was not making those calls when the file was written. In the Amazon S3 Terraform setup file for a customer-held bucket with Enterprise Frontier Safeguards (EFS) on Claude Platform, the `anthropic-verify` policy belongs to the role for "Test setup" and later checks. Five of its statements are granted ahead of time so that a later use needs no update:

| Statement | Grant |
|---|---|
| `ReadInventoryManifests` | `s3:GetObject` on inventory `manifest.json` and `manifest.checksum` files |
| `ListInventoryReports` | `s3:ListBucket` on `inventory/*` and `safeguards-data/inventory/*` |
| `ReadBucketTags` | `s3:GetBucketTagging` |
| `ReadIntelligentTieringConfiguration` | `s3:GetIntelligentTieringConfiguration` |
| `DescribeBucketKey` | `kms:DescribeKey` on the bucket's key |

A comment above each of these statements says so.